**I mistyped the domain on a second Docker Compose host. The first host is right. Do I need to rerun MCP tunnel setup?**

You don't. On a Claude Enterprise MCP tunnel running on Docker Compose with a server certificate that setup issues, skip removing the stored domain and skip running setup when only an added host has the wrong domain or ID.

Fix it on that host instead. Correct its `.env`, and if the tunnel ID is new, store a connect token there. Then copy the first host's certificate to that host only. Copying the certificate applies the change. For a research preview tunnel in claude.ai, these instructions hold only on release 3.0.0 or later.